**Overriding config for a single computer action in the Claude API**

Config overrides for the Claude API's beta computer toolset are defined action by action, with a separate object type for each. For the two keyboard actions `hold_key` and `key`, the types are `BetaComputerHoldKeyConfig` and `BetaComputerKeyConfig`. For the mouse actions `left_click` and `left_click_drag`, the beta Messages reference lists `BetaComputerLeftClickConfig` and `BetaComputerLeftClickDragConfig`. These four are not the full set, since `double_click`, for example, has `BetaComputerDoubleClickConfig`.